**Two numbers to watch for prompt caching on the Claude API, and I keep mixing them up. What does `diagnostics` say that `cache_read_input_tokens` doesn't?**

They answer different questions. The `diagnostics` field comes from cache diagnostics, which compares your Messages API request with the earlier one whose response `id` you passed as `diagnostics.previous_message_id`. It tells you whether your request changed. `usage.cache_read_input_tokens` tells you whether the prompt cache hit. The comparison looks at request structure, independent of whether the cache actually hit, so neither field replaces the other.

Read as a pair, they show where to look. Zero cache reads with a `tools_changed` reason points at your tool list. Zero cache reads with `diagnostics: null` points at an expired cache entry or a prompt below the minimum cacheable length.